Claude Managed Agents is priced on consumption, and the charge has two parts. The first is tokens, billed at standard Claude Platform token rates. The second is active runtime, billed at $0.08 per session-hour. Anthropic gave these terms in its article announcing Managed Agents, dated April 8, 2026, and points to its docs for full pricing details.